An organization directory resync starts asynchronously, and the Claude Compliance API has separate activity types for its start and its outcome: `org_directory_resync_started` for the start, `org_directory_resync_completed` for success and `org_directory_resync_failed` for failure. Directory sync itself is tracked under other names. Beginning its setup is `org_directory_sync_add_initiated`, activating it is `org_directory_sync_activated`, and deleting it is `org_directory_sync_deleted`.